**Q: Having the host approve recording every time is a pain. Can my Zoom Meeting SDK app get raw recording access without that step?**

Yes, with an OAuth app privilege token, which lets the app skip requesting permission from the host. The Windows raw video capture guide in the Zoom plugin (Anthropic's knowledge-work-plugins repository) marks this as an advanced option with three steps. First, the OAuth app requests the scope `Meeting_token:read:admin:local_recording` (admin) or `Meeting_token:read:local_recording` (user). Second, it calls the REST API:

```
GET /meetings/{meetingId}/jointoken/local_recording
```

Third, it passes the token to the SDK through the `app_privilege_token` join parameter. The meeting itself must still have local recording enabled for Raw Recording to work.